**I usually carry pepper spray and a laser pointer when I travel for talks. Can those come into Code with Claude?**

No, both are on the prohibited items list in the Code with Claude Code of Conduct. Pepper spray is banned together with stun guns, Tasers, mace and similar devices, and laser pointers are banned together with laser-equipped devices. The list also covers weapons of any kind, including replicas; firearms or any device designed to launch a projectile; explosives, fireworks or hazardous materials; illegal substances or drug-related items; alcohol not purchased or served by the venue; and aerosol containers such as spray paint or air horns.